# Design note: which side calls to cache in a Claude API agent

An agent makes its main conversation calls to the Claude API and also two kinds of auxiliary call. This note settles how each kind treats prompt caching, which reuses a previously processed prompt only when the rendered prefix (`tools`, then `system`, then `messages`) matches exactly up to a `cache_control` breakpoint.

**Forks of the conversation.** Summarization, compaction and sub-agent work each run as a separate API call that starts from the parent conversation. To read the parent's cache, such a call must present the parent's prefix unchanged. Any difference in a rebuilt `system`, `tools` or `model` makes it miss that cache entirely.

*Decision:* the fork code receives the parent's request and copies those three fields verbatim. Its own instruction, for example a request to summarize, is appended at the end of `messages`.

**Model choice.** Caches are model-scoped. A fork sent to a different model cannot use what the parent cached, and switching the main conversation to another model midway invalidates its entire cache.

*Decision:* the model is fixed when a conversation starts, and forks that are meant to hit the cache inherit it.

**One-off calls.** Some calls have prompts that differ from the very beginning, for instance where the first 1K tokens are new on every request. No two of them share a prefix, so there is nothing to reuse. A `cache_control` marker would incur the cache-write premium each time, and the entries written would never be read.

*Decision:* these calls carry no `cache_control`.